# Code review: adding Claude Tag and releasing an encryption key

**The change.** A pull request for the Anthropic Terraform provider adds `anthropic_beta_claude_tag_*` resources to an existing configuration, exports an Enterprise Admin API key as `ANTHROPIC_API_KEY`, and destroys an `anthropic_external_key` resource. The existing Claude API block is unchanged:

```hcl
provider "anthropic" {
  organization_id = "00000000-0000-0000-0000-000000000000"
}
```

**Comment 1: isolate Claude Tag.** These beta resources manage Claude Tag in Slack for a Claude Enterprise organization, and they take an Enterprise Admin API key. Give them a separate configuration or a provider block of their own, pinned to the Claude Enterprise organization.

**Comment 2: the existing block will pick up the wrong key.** It names no credential. The provider uses the first one it finds: `profile`, `api_key`, or `auth_token` in the block, then `ANTHROPIC_API_KEY`, then `ANTHROPIC_AUTH_TOKEN`, then the profile named by `ANTHROPIC_PROFILE`, then the federation environment variables, and finally the active profile. The exported Enterprise key therefore outranks everything outside the block. If the configuration stays shared, set `profile` in each of the other blocks:

```hcl
provider "anthropic" {
  organization_id = "00000000-0000-0000-0000-000000000000"
  profile         = "platform-team"
}
```

**Comment 3: the external key can't be deleted.** This key is attached to a workspace, and attachment is one-way. Destroy deletes the key configuration only while no workspace uses it, and archived workspaces count. Since the goal is to stop managing the key in Terraform, replace the resource with a `removed` block:

```hcl
removed {
  from = anthropic_external_key.main

  lifecycle {
    destroy = false
  }
}
```